A Microsoft Foundry deployment of `claude-sonnet-5-6`, the ID for Claude Sonnet 5.6, is created with **Custom settings**. That path is where you select the hosting option, the choice that fixes where prompts are processed. Foundry's default is **Hosted on Azure**, and it comes with two limits: certain features are unsupported under it, and some Azure subscriptions don't have access to it at all.